**Which version and beta values to send**

Omar, a contractor automating reports for an accounting office, has copied a request template from a different project. The template has blank slots for an API version and a beta flag. He wants to start an agent deployment immediately and is unsure what to fill in.

He is calling the Claude API's Run Deployment Now endpoint, `POST /v1/deployments/{deployment_id}/run`, which is in beta. Anthropic's example requests for it send these two headers:

```bash
-H 'anthropic-version: 2026-10-21' \
-H 'anthropic-beta: managed-agents-2026-04-01'
```

The same pair of values appears in all three curl examples: the direct one to `api.anthropic.com`, the one for Claude Platform on AWS, and the one for Google Cloud (Anthropic managed). Both headers are listed as optional for this endpoint, and Omar fills his template with these values to match the examples.